A marketing technologist at a hotel group is cataloguing what an agent could reach in the company's Contentful space. He has covered entries and assets, and now asks whether the AI features configured inside Contentful are within reach as well.

The Contentful MCP plugin's listing in the Claude marketplace includes tools that work on AI actions: create_ai_action, delete_ai_action, get_ai_action and get_ai_action_invocation. Going by their names, two create or delete an AI action, one gets an AI action, and one gets an invocation of one.

Which of them an AI client actually sees is up to the space admin. The Contentful Remote MCP App lets individual tools be toggled on or off, so the admin could expose get_ai_action and get_ai_action_invocation while leaving create_ai_action and delete_ai_action switched off.